A retailer runs several Slack workspaces on Slack Enterprise Grid. Headquarters staff can message Claude directly, but people whose home workspace is the stores workspace report that their direct messages don't work.

With Claude Tag (Team and Enterprise plans), one-to-one DMs work only for people whose home workspace is paired with the Claude organization. Here only the headquarters workspace was paired.

On Enterprise Grid, when a Slack Org Owner or Org Admin sends `@Claude connect`, the reply carries two codes. The code beginning `workspace_…` pairs one workspace, and the code beginning `enterprise_…` pairs the whole grid. If DMs should work for everyone, pair the grid with the `enterprise_…` code. An Owner of the Claude organization redeems it within 15 minutes of generation, and a workspace or grid pairs with one Claude organization at a time.